**`permission_policy` set to `always_ask` (TypeScript Claude Agent SDK)**

Setting a custom tool's `permission_policy` to `always_ask` in the TypeScript Claude Agent SDK prevents allow rules from approving that tool's calls, and this includes entries in `allowedTools`. The permission mode still matters. Claude Code denies those calls in `dontAsk` mode. In `auto`, `plan`, or `bypassPermissions` mode, it can approve them before the `canUseTool` callback runs.